# Decision guide: choosing a baseline under `performance-insights`

The merchant agent in Anthropic's commerce-agents repository has a skill, `performance-insights`, that requires the comparison to be chosen for the question and named in the answer. The branches below summarize its rules.

**Is the question how the week went?** Use the prior period.

**Could the swing be seasonal?** Use the same period last year. Before calling the swing unusual, recall the seasonal patterns the operator has stated, and say which pattern it does or does not fit.

**Is the question about a specific change?** Compare before and after that change. Candidate causes such as a campaign window, a stockout or sell-out, or an applied or pending price move get checked against tool data for the same dates. The label "cause" is allowed only when the timing lines up and the movement falls in the segment that the candidate would affect. Failing that, the finding is a correlation, reported with the read that would settle it.

**Is it pace against the last run or against peers?** Fetch that comparable as a separate `query_metrics` series, name it, and explain what makes it comparable. Report the gap at the same point in the cycle, not the two totals.

**Does the data hold no comparable, as in a first run or first season?** Say so, describe the pace on its own terms, and offer the closest substitute available in the data with a label marking it as one.

**Has the operator stated a target, in the conversation or in `recall_memories`?** Produce a pace report from returned figures: the figure so far, the elapsed share of the period, and the average the remainder needs. A goal or pattern stated during the flow is saved with `save_memory`. Without a stated target, none is supplied.